`classification_prompt` and `actual_intent` are the Python names for two variables in Anthropic's ticket routing examples for the Claude API. The first holds the prompt sent to Claude, and the second holds the correct label from a test case. The examples in other languages spell them differently:

| Language | Prompt | Test-case label |
| --- | --- | --- |
| Python | `classification_prompt` | `actual_intent` |
| TypeScript, C#, Go, Java | `classificationPrompt` | `actualIntent` |
| PHP | `$classificationPrompt` | `$actualIntent` |